A network engineer, Dev, asked Claude Code to reword his workshop agent's instructions. The edit is saved, yet in the conversation he already had open the agent behaves as before.

This is expected in "Ship Your First Managed Agent", the Claude Managed Agents workshop in anthropics/cwc-workshops. Its CLAUDE.md says that optional changes take effect on the next dashboard rerun or `check.py` run, each in its own way:

- A changed prompt becomes a new agent version.
- A changed skill folder becomes a new skill version.
- A changed `memory-seed/` folder becomes a freshly seeded memory store.

Sessions that are already running keep what they started with, which is why Dev's open conversation shows no difference. He needs to rerun the dashboard or run `check.py`, so that the new agent version exists, and then start a new session to see the change.